`advisor` and `subagents.predefined_agents` are different members of the `multiagent_20261001` block in Claude Managed Agents (beta), and an advisor goes in the first. An advisor is a model that the agent consults mid-turn, configured in the form `advisor: {"type": "enabled", "model": ...}`. The roster in `predefined_agents` holds only agents to delegate to: ID strings, agent references and `{type: "self"}`. Advisor models are not available on Amazon Bedrock.